**What are the CMake requirements for the Zoom plugin's Linux Qt demo? Does it have to be Qt6?**

No, Qt5 is offered as an alternative. The Linux Qt example in the partner-built Zoom plugin (anthropics/knowledge-work-plugins) builds a project named `VideoSDKQtDemo`. Its `CMakeLists.txt` asks for CMake 3.14 as the minimum version and sets the C++ standard to 17. It locates the Qt Core and Widgets components with a Qt6 `find_package` call and shows the Qt5 form in a comment. For audio it requires ALSA, found with its own `find_package` call:

```cmake
cmake_minimum_required(VERSION 3.14)
project(VideoSDKQtDemo)

set(CMAKE_CXX_STANDARD 17)

find_package(Qt6 COMPONENTS Core Widgets REQUIRED)
# Or: find_package(Qt5 COMPONENTS Core Widgets REQUIRED)

find_package(ALSA REQUIRED)
```